**Why a hook's note to the auto mode classifier went missing**

Several rules can shorten or remove a note that a Claude Code `PostToolUse` hook writes for the auto mode classifier. If the call was to certain read-only tools, among them `Read`, `Grep` and `Glob`, the note is thrown away. If the hook ran in the background, its answer came after the tool result was recorded, so the note is ignored. If all hooks on the call together wrote more than 2,000 characters, the excess is cut. These rules govern the `classifierContext` field, which needs v2.1.236 or later.